What a tool function returns does not have to be exactly what Claude receives. If the raw output of a `search_database` tool needs transforming first, or the result should carry `cache_control` for prompt caching, your code can alter it before it is sent. No hand-written loop is required for that. The tool runner, the beta Claude SDK helper that automates the agentic loop, offers this as result modification.